**`prependPlugins` and `appendPlugins` in `~/.claude/settings.json`**

In Claude Code, `prependPlugins` and `appendPlugins` can be set in the user settings file `~/.claude/settings.json` to order a person's own mods, which are plugins that run code. Two conditions must both hold: the machine has no managed settings or `managed-mcp.json` file, and the session's credential isn't a Team or Enterprise `/login`. In any other case Claude Code ignores both keys in user settings. A user's list has no effect on the built-in guard, Claude Code's policy mod: it neither adds nor removes it.